**One missing name, two different symptoms**

When the name of a skill or plugin was unavailable, the effect depended on its kind. A plugin could be listed with `plugin_name` equal to `third-party`. A skill could lose the affected chats from its spend, reducing `estimated_overage_spend` and reducing or nulling `attributed_list_price`. This applied to some items not made by Anthropic, in chats that the November 20, 2026 session change had reached. The Claude Enterprise Analytics API endpoints involved were Get Plugin Usage and Get Skill Usage.